Fifteen tools make up one Claude marketplace plugin for searching training, operations, and performance data. Three have names about meetings: `fetch_meetings`, `fetch_meeting_items`, and `fetch_meeting_transcripts`. Two refer to curriculums (`fetch_curriculums`, `fetch_curriculum_assignments`) and two to updates (`fetch_update_assignments`, `fetch_update_templates`). The other eight are `fetch_goals`, `fetch_groups`, `fetch_profile_documents`, `fetch_responsibilities`, `fetch_scorecards`, `fetch_softwares`, `fetch_users`, and `search_content`. This tool set belongs to the Trainual plugin for Claude, where access follows each user's Trainual permissions.